During a long-running session with a Claude 4 model, the context window fills up, and earlier important information can be lost. A developer can have this handled automatically and can tune the behavior through configurable triggers and retention policies. Two strategies are on offer: one that clears old tool results, called tool use clearing (`clear_tool_uses_20250919`), and one for extended thinking blocks, called thinking management (`clear_thinking_20251015`), which works only with thinking enabled. The feature that groups these two strategies is context editing.